Two functions back a bakery chain's Claude agent: one reads tomorrow's baking plan and the other overwrites it. The developer keeps a hard-coded list of "dangerous" names in her handler, because she assumes that approval rules can't differ per function.

They can. In Claude Managed Agents, each custom tool (a function that your application executes) takes its own `permission_policy`, placed beside `input_schema` in the definition. The three values are `always_allow`, `always_ask` and `auto`. A tool that omits the field gets `always_allow`, so the overwrite function has no approval step until she sets one:

```json
{
  "type": "custom",
  "name": "overwrite_baking_plan",
  "description": "Replaces tomorrow's baking plan for one shop.",
  "input_schema": {
    "type": "object",
    "properties": { "shop": { "type": "string" } },
    "required": ["shop"]
  },
  "permission_policy": { "type": "always_ask" }
}
```

Her handler then reads `evaluated_permission` on each `agent.custom_tool_use` event instead of consulting her list.